When the script that supplies Claude Code's API key stops working, start by running that same command yourself in a shell to see it fail. An expired-session report means you should sign in again with the credential provider, such as SSO or a secrets vault. Running `/login` is no remedy, since a saved login ranks below the helper's output while the `apiKeyHelper` setting remains in place. This applies to the error `Your apiKeyHelper script is failing`.